**Five actor variants in the Claude API's Invites resource**

Five variants make up the actor type of the organization Invites resource in Anthropic's Claude API. Three of them are `OrganizationInviteUserActor`, `OrganizationInviteServiceAccountActor` and `OrganizationInviteAdminAPIKeyActor`, and the definition adds "2 more" after them. A value of the type is one of these alternatives, since the variants are joined by "or" in a union. The union is named `OrganizationInviteActor`.